A small team building a recipe-planning service wants Claude's most capable models but has no wish to operate a storage bucket for safety records. They ask what they get if they skip that setup.

They get the default option, called Anthropic managed. Like Enterprise Frontier Safeguards (EFS), the beta Zero Data Retention offering for eligible organizations, it provides Claude's most capable models and is checked by automated safety monitoring that Anthropic runs. The difference is location. Sealed Safety Data (encrypted prompts, responses and model reasoning) goes to Anthropic-managed storage, whereas EFS writes it to the customer's bucket.

Review differs too. On Anthropic managed, Safety Cases, the cases flagged by monitoring, are reviewed by a small, specialized team at Anthropic or by the customer's team. Enterprise Data Controls is what covers review and the encryption key on Anthropic managed, should the recipe team want to change either.